A company may want the services on its own verified domains to be connectable only from Claude accounts that belong to its organization. On a Claude Enterprise plan, an Owner or Primary Owner can arrange this by blocking outside accounts from connecting to those services through connectors, Claude's links to apps and services. The capability is known as restricting verified-domain connectors to your enterprise.